Seeing what one person in a Claude Enterprise organization did each day calls for metrics from several products. From chat come conversations, messages, projects, files and artifacts, while Claude Code contributes sessions, commits, pull requests, lines of code and tool actions. Chat and Cowork unified adds chat activity and Cowork sessions, and other Claude products appear as well. The Claude Enterprise Analytics API delivers all of this as user activity data.